# Continue or move: what happens to the original

Claude Code Projects (public beta) lets Claude coordinate a stream of work from one project conversation, with threads as the sessions that carry out each task. Two menu options bring earlier work into a project, and they treat the original differently.

## Continue in project leaves the session in place

This option appears for some sessions that you started yourself, and it isn't shown on Team or Enterprise plans. Its submenu offers two kinds of destination.

With **Continue as new project**, a new project opens, Claude reads the session, and it posts **Setup recommendations** in the project conversation for you to confirm. Your session list still holds the original. A session that was mid-turn keeps running, and stopping it is up to you if you don't want it and the project working at the same time.

Picking an existing project opens that project instead. A message sent on your behalf asks Claude to read the session and pick up where it left off, and the original remains in the session list unchanged.

## Move to project copies and archives

On Pro, Max, Ultra, and Team plans with Projects, **Move to project** starts a new thread from a copy and archives the original.

For a claude.ai chat, the copy holds the messages and files. The original goes under **Archived** in your chats list, where deleting is possible and unarchiving is not.

For a cloud session, the copy holds the messages and the files you attached, but it leaves out any work that Claude hasn't pushed to the repository. The original joins your archived sessions and can be either deleted or unarchived.

Most archived originals are deleted automatically, 14 days after the move at the earliest.